As an optimization, a developer at a property management firm skips any Claude Enterprise cloud session whose timestamp matches the stored one. The session archive now lacks recent messages, and a few sessions were inserted twice.

Polling the Compliance API's `GET /v1/compliance/apps/sessions/remote` with `order_by=updated_at` calls for these steps on every run:

1. Pass each `next_page` value as `page`, keeping the same parameters on every request, until `next_page` is `null`. The list follows new activity and ends on reaching the present.
2. Deduplicate sessions on `id` and keep the latest entry. Overlapping runs repeat sessions, and a single run can repeat one that is active during it.
3. Fetch the transcript again from `GET /v1/compliance/apps/sessions/remote/{session_id}/messages`, even when `updated_at` is unchanged.
4. Deduplicate the transcript's messages on their own `id`.

The skip has to go, since it breaks step 3.